An events-company developer adds code for working with meeting attendees to his Windows app, pulls in the header for that feature, and gets build errors. The Zoom plugin's skill for the Zoom Meeting SDK for Windows (Anthropic's knowledge-work-plugins repository) describes an ordering rule between two component headers. `meeting_service_components/meeting_audio_interface.h` must be included before `meeting_service_components/meeting_participants_ctrl_interface.h`, otherwise build errors result. The rule fits into the skill's full include order:

```cpp
#include <windows.h>      // MUST be first
#include <cstdint>         // MUST be second (SDK headers use uint32_t)
// ... other standard headers ...
#include <zoom_sdk.h>
#include <meeting_service_components/meeting_audio_interface.h>  // BEFORE participants!
#include <meeting_service_components/meeting_participants_ctrl_interface.h>
```

He places the audio header on the line above the participants header, with both after `<zoom_sdk.h>`, and builds again.